**Textbook passage: tone, layout and the prompts that steer them in Claude**

Tone and layout are separate properties of a response. On tone, Claude's latest models differ from previous models in three respects. Their progress reports rest on facts and avoid self-celebration. Their phrasing is slightly more fluent and colloquial, and less machine-like. They are also briefer, and might omit a detailed summary for efficiency unless prompted to include one. These are general defaults, and some models differ from them.

Layout concerns Markdown, the markup for headings, emphasis and lists. Consider a developer generating architecture overviews who wants paragraphs. The simplest lever is the wording of the instruction. "Do not use markdown in your response" names only what to avoid, whereas "Your response should be composed of smoothly flowing prose paragraphs" names the target. Claude is steered more effectively by the second kind.

A second lever is the look of the prompt. Its formatting might carry over to Claude's, so a prompt rewritten without Markdown can yield less Markdown in return.

The heaviest lever is a detailed block of guidance, such as one wrapped in an `<avoid_excessive_markdown_and_bullet_points>` tag. It directs Claude to fold items into sentences in place of bullets or numbers and singles out technical writing. It closes with a purpose:

```text
Your goal is readable, flowing text that guides the reader naturally through ideas
rather than fragmenting information into isolated points.
```

Depending on the model, a block this strict can suppress structure that the content needs. Claude Fable 5.1, for example, already formats sparingly.